Right after making a credential container for an end user in Claude Managed Agents (beta), an application already has the ID, name, tags and timestamps it may want to save, because the create response carries all of them. The ID arrives in `id`, with a value like `"vlt_01ABC..."`. The name and tags come back in `display_name` and `metadata`, the times in `created_at` and `updated_at`, and `archived_at` holds `null` at this point. The object is marked `"type": "vault"`, and it is the complete vault record.